**When `content_scan.reason` has a value (Claude Enterprise Plugins API)**

The meaning of `content_scan.reason` depends on the rest of the plugin's scan object. With an `assessment` of `warn` or `fail`, it names the main concern, or is `null` if the scan reported none. With a `status` of `errored`, it says why there is no `assessment`. In every other case it is `null`. Requests that send the `ce-plugins-2026-09-01` beta receive the `warn` and `fail` values spelled with hyphens where the underscores would be, so `credential_exposure` reads `credential-exposure`.